# Questions about blocked model switches in automated Claude Code sessions

These answers cover switches requested without a person at the prompt: from an Agent SDK host, over Remote Control, or in a non-interactive `claude -p` run. They involve PreModelSwitch hooks, which decide whether Claude Code may change models.

**Why doesn't the error name the model my application requested?**
Switches from an Agent SDK host or Remote Control are reported as `Model switch blocked by a PreModelSwitch hook`. The form "Model switch to <model> was blocked by a PreModelSwitch hook" goes with typed commands. Either way the session stays on its current model.

**My hook answers `ask`. Why is the switch blocked?**
When a hook answers `ask` without a reason, a control request has no means of showing the confirmation prompt, so the reason given is `confirmation required, and this session cannot ask`. In a `-p` run, a `/model` command hits the same condition and appends `(run /model interactively to confirm)`. Perform the switch in an interactive session, or alter what the hook decides for that model.

**The control stream closed during the hook. Does the switch go through?**
No. `PreModelSwitch hooks were cancelled (the control stream closed) before answering` means there was no verdict, as does `a PreModelSwitch hook failed before answering`. Claude Code treats neither as approval. Use `claude --debug` to see the failure and then switch again.

**Switches keep being refused over plugin hooks, yet we manage no plugins. Why?**
That matches Claude Code before v2.1.260, where the message was `plugin hooks could not be loaded, so PreModelSwitch hooks could not be checked; see the debug log`. After a single retry of the plugin load, it refused later switches in that session even with no managed plugins. Restart the session to trigger a fresh load.